**Remove Slack Channel: repeated and unsupported removals**

Remove Slack Channel, which takes a Slack channel out of Claude Tag through Anthropic's beta Organization API, retires the channel's identifier right away.

```
DELETE /v1/organizations/claude_tag/slack_channels/{id}
```

The identifier returns 404 as soon as the request returns, so a repeated removal returns 404. Removing a group direct message returns 400, and so does removing a channel that holds configuration this API does not manage.